Only a single spend limit is displayed in Claude Desktop, so an LLM gateway marks the one to show by setting `"is_active": true` on its `limits` entry in the `GET /api/oauth/usage` response. Whether that limit covers a day, a week or a month is expressed as `daily`, `weekly` or `monthly` in the entry's `group` field. A displayed limit with a weekly period would carry `"kind": "spend"`, `"group": "weekly"` and `"is_active": true`.